# Decision Guide: Which Zoom Meeting SDK Web View Fits the Project?

The `zoom-meeting-sdk-web` skill in the partner-built Zoom plugin (anthropics/knowledge-work-plugins on GitHub) gives criteria for choosing between the two views of the Zoom Meeting SDK for Web. Client View shows a meeting across the whole page. Component View places a meeting inside a container of the developer's choice.

**Can the meeting occupy the entire page?** A full-page meeting experience being acceptable is one of the skill's conditions for Client View. When the meeting must sit in a specific area of the page, the skill points to Component View.

**Does speed of integration matter more than customization?** The skill recommends Client View when quick integration is the priority, and when the familiar Zoom meeting interface is wanted. It recommends Component View when custom positioning and resizing is required.

**Which framework is in use?** Building a React, Vue or Angular application is listed as a reason to use Component View.

**Which coding style does the team want?** Client View works through `ZoomMtg`, a single global object with a callback-style API. Component View works through an instance returned by `ZoomMtgEmbedded.createClient()`, and its API is built on Promises. A preference for async/await syntax therefore leads to Component View.

One requirement stays the same whichever view is chosen. Each needs a JWT signature, the token passed when joining a meeting, and that signature has to come from a backend server. The skill's warning is explicit: "Never expose your SDK Secret in frontend code!" A plan for either view should include a backend auth endpoint from the start.